**Domestic Work and the Problem of Invisibility: The Case of Ask Aya**

An estimated 2.2 million people make up the workforce of nannies, house cleaners, and home care workers that the National Domestic Workers Alliance (NDWA) represents. These workers often do their jobs in isolation. They have no HR department and few of the protections that other workers take for granted.

Ai-jen Poo, NDWA's Co-founder and President, told Anthropic that invisibility defines this workforce. A person could walk into any neighborhood without knowing which homes are also workplaces, because, in her words, "There's no list, no registry." Only the worker and the boss know that the worker is there. Poo said this condition also defines the challenge of organizing and of improving working conditions, and she gave it as the reason that technology has been such a powerful tool for the organization.

NDWA's response includes Ask Aya, an AI support tool that it built on Claude and that is governed by the workers it serves. The aim is to bring decades of organizing and rights knowledge to a worker at the moment of need. Alistair Stephenson, NDWA's Chief Strategy and Impact Officer, described the tool as built by and for domestic workers. It exists, he said, to help a nanny, cleaner, or home care worker get through a hard workplace moment and self-advocate when alone, unsure, or afraid to ask someone else.

Stephenson also argued that these jobs belong in discussions of AI disruption, although they are not usually the first ones that people think of. He called care one of the fastest-growing and most essential sectors of the economy, and said that it rests on human relationships, trust, judgment, and dignity that AI cannot replace.